Solve Intelligence, which builds patent AI with Claude, has never failed a security review, according to Anthropic's case study of the company. It guarantees no model training and holds zero data retention agreements with its sub-processors. It also encrypts data in transit and at rest, is SOC 2 Type II certified and runs independent penetration testing, so firms trust it with confidential inventions.